If `claude remote-control` exits with an error, or `claude --remote-control` opens an interactive session that has Remote Control turned off, one cause to check is a missing eligible login, since that is how each command behaves without one. To fix it, start Claude Code with `claude`, enter `/login`, and sign in through claude.ai. That sign-in is the authentication requirement for Remote Control, the Claude Code feature that lets claude.ai/code and the Claude mobile app connect to a session on your machine.